**Allow members to add previous Claude Science app work** may be offered even when an organization's data and compliance configuration isn't yet supported for Claude Science (beta) in Claude. An Owner or Primary Owner looks for it in **Organization settings > Claude Science** and, if it's available, can turn it on so members can add their standalone app work to Claude. Organizations using custom roles also turn on **Add previous Claude Science app work** in **Organization settings > Roles**. If the setting is unavailable or left off, ask members to keep their own copies of the files and chats they need.